`slack_channel`, `slack_parent_channel`, `slack_workspace` and `slack_grid_channel` are the source types with an ID field in the Claude Tag API (beta, Claude Enterprise organizations only), where a source names the level that a setting's value comes from. That ID field is never `null`. The first two types, for the channel and a code channel's parent, use `slack_channel_id`. `slack_workspace`, for the workspace or settings stored on its Grid, uses `slack_workspace_id`. `slack_grid_channel`, for the same channel under another Grid workspace, uses `slack`, holding Slack's own `workspace_id` and `channel_id`.

```json
{"type": "slack_workspace", "slack_workspace_id": "slws_011CZkZnWa7xPc3uJfZe5LgT"}
```